# The Readwise Plugin for Claude

Readwise is a plugin listed in the Claude marketplace at claude.com/marketplace/plugins/readwise, under the tagline "Save, read, search, and learn." Through it, Claude can reach a user's full library, which holds two kinds of material: Readwise highlights and Reader documents.

The listing names several things a user can do with that library from Claude. Highlights and documents can be searched semantically, meaning by sense rather than only by exact wording. A user can also save new documents, create new highlights, move documents, and tag them. The listing ends its list of actions with "etc.", so these are examples and not a complete account.

Claude performs these actions through tools, which are named operations that the plugin exposes. There are 22 of them, and each name begins with one of two prefixes. Six start with `readwise_` and cover Readwise highlights and the daily review. The other sixteen start with `reader_` and cover Reader documents, tags, highlights and exports.

The marketplace listing also makes a claim about what the tools add up to. In its words, "Using the exposed tools, you can trivially triage your library, organize your library, and give Claude access to every word of everything you've read." The description of triage and organizing as trivial is the listing's own, as is the statement that Claude gains access to every word a user has read.